A technical lead at a property management firm is sketching an internal tool in which staff place calls beside a tenant's record. He needs to decide which parts run in the browser and which stay on the server.

The phone skill of the Zoom plugin, a partner-built Claude plugin, has a reference file that adopts four architecture patterns from Zoom's CRM-Sample repository, judging them useful:

- Smart Embed as a dedicated iframe sidebar component.
- Server-only OAuth token handling with `next-auth` callbacks.
- An API route pattern that reads the session token and calls the Zoom Phone APIs.
- A client-side event listener for Smart Embed message events.

Applied to his sketch, the browser holds the Smart Embed iframe in its sidebar and listens for its message events. The server handles the OAuth tokens through `next-auth` callbacks, and API routes read the session token before calling the Phone APIs.